**Comparing the three Angular skills in the Form.io plugin for Claude**

The Form.io plugin in the Claude marketplace includes six named skills: formio-actions, formio-api, formio-application, formio-angular, formio-angular-form and formio-angular-resources. The last three target Angular, and they differ in how much of an application they touch.

| Skill | Unit of work | Role |
|---|---|---|
| formio-angular | An Angular application | Framework implementor and router |
| formio-angular-form | One embedded form | Embedding with `<formio>` |
| formio-angular-resources | One resource NgModule | Extension sub-skill |

The widest in scope is formio-angular, which is the Angular framework implementor for the Form.io skill library. It works as a router over two branches. One branch builds or extends an Angular application around a Form.io project using the `@formio/angular` package.

Narrower is formio-angular-form, whose subject is placing a Form.io form inside an Angular application with the `<formio>` component that `@formio/angular` provides. Its topics include mounting the component, its event surface, the live `Webform` instance, and change detection, which it treats both under zone.js and in zoneless Angular.

The third, formio-angular-resources, is described as an Angular-explicit extension sub-skill. It adds, regenerates or repairs a single resource NgModule. It also comes with a stated condition: it works in an Angular workspace whose `AppModule` already has `FormioAppConfig` wired.